**Code Modernization plugin: step times**

The Code Modernization plugin (`code-modernization` in the `claude-plugins-official` marketplace) lists rough durations for its steps in its README. They apply to systems of tens of thousands of lines. Preflight takes 3 to 4 minutes and assess takes 5 to 8. Map and extract-rules each run 5 to 15 minutes, and brief needs about 5. For the build work, one module takes 15 to 30 minutes, while an uplift pilot (the first small unit moved to a newer version of the same technology) takes about 15.